**My preview bubble hangs forever when a user interrupts a Claude Managed Agents session. I close it when the final `agent.message` arrives. What am I missing?**

The final event doesn't always come. Previews are the streaming deltas you get by setting `event_deltas[]` on the beta endpoint `GET /v1/sessions/{session_id}/events/stream`. When a model request ends early, through either an error or an interrupt, it produces no final event, so code that waits only for `agent.message` keeps waiting.

In that case the request's terminal `span.model_request_end` event is what closes the preview. Give your handler two exits: when the final event arrives, show its complete content, and when `span.model_request_end` ends a request that produced no final event, close the open preview.